The `supplier-quote-request` skill in Claude for Manufacturing states a condition that holds every supplier draft only once, in a notice above the drafts, such as "Held, all three drafts: no contact email on file; no response date in the package." Each draft then gets one short status line above its block, "Held: the shared conditions above", plus any condition that is that supplier's alone. Supplier-specific conditions sit only beside the drafts they affect and never in the shared notice. Every held draft still says it is held.